`level_three_db` is the vector database object for the Level 3 evaluation in the Claude Cookbook's retrieval augmented generation (RAG) guide (July 2024). It is an instance of the guide's Python class `SummaryIndexedVectorDB`, created under the name `"anthropic_docs_v3"`. Its `load_data` method is then given the JSON file of summary-indexed Claude documentation, in which each chunk has a summary that the re-ranker reads.

```python
level_three_db = SummaryIndexedVectorDB("anthropic_docs_v3")
level_three_db.load_data("data/anthropic_summary_indexed_docs.json")
```